Once a month, someone at a restaurant group opens the menu-planning project in claude.ai and types its attachment names into a spreadsheet. A developer wants to script the chore.

The List project attachments endpoint of the Claude Compliance API, available to Claude Enterprise organizations, returns that list. It takes the project ID in the path and a Compliance Access Key (created in claude.ai, with the `read:compliance_user_data` scope) in `x-api-key`:

```bash
curl --fail-with-body -sS -G \
  "https://api.anthropic.com/v1/compliance/apps/projects/claude_proj_01KGp4eZNug9ri4kE35RSppq/attachments" \
  -H "x-api-key: $ANTHROPIC_COMPLIANCE_ACCESS_KEY" \
  -H "anthropic-version: 2026-10-21"
```

One request yields one page. To continue, take the opaque `next_page` token from the response and send it as the `page` query parameter. Stop only when `has_more` is `false`: a page can be short, or even empty, while `has_more` is still `true`.